**Reviewers in the Claude Code Migration Kit**

Reviewers in Anthropic's Claude Code Migration Kit are, in the words of its CLAUDE.md, "adversarial, separate, and read-only." Each unit of work gets two of them, running in separate contexts. They assume the work is wrong and touch nothing, and every finding they report cites a rule or a source line. When the two disagree, a third reviewer rules on the dispute, defaulting to not-confirmed. Fixers, the agents that make corrections, apply confirmed findings only.